**The workspace download got interrupted. How do I try again?**

*My laptop lost Wi-Fi and now Claude Desktop on third-party (3P) says "Couldn't download Claude's workspace." Do I have to reinstall?*

No. The workspace is the virtual machine bundle that Claude Desktop on 3P downloads from `downloads.claude.ai`, and when an earlier attempt was only interrupted, another attempt is enough. Click **Retry** on the **Couldn't download Claude's workspace** message, or start or open a task.

Restarting the app also triggers the workspace download if the Claude tab is on. The exception is a configuration in which `disableAutoUpdates` is `true`, where a restart doesn't try this download. In that case, use **Retry** or a task. If the same message returns on every attempt, the usual cause is a proxy, secure web gateway, or web filter in the path.